**String properties with a default value in PHP Managed Agents classes**

`Anthropic\Messages\TextBlockParam` already stored its `type` as a string with a default, and the PHP SDK for Claude API version `2026-10-21` extends that design to required properties that allow one value, mostly the `type` of Managed Agents classes under `Anthropic\Beta`. An event check becomes:

```php
$event->type === 'agent.message';
```

The change skips optional properties, so `Anthropic\Beta\Environments\BetaPackages` still has an enum for `type`. The cases that disappear include `Type::AGENT_MESSAGE` and `Anthropic\Beta\Sessions\Events\ManagedAgentsTextBlock\Type::TEXT`.